Timing differs by host when a Claude Enterprise MCP tunnel install with a wrong ID receives connect tokens from the correct tunnel. The first host can store its token during the credentials stage, after asking an Owner (Owner or Primary Owner) for one. A host in the other role holds back at that stage and stores a token only once a later step of the correction calls for it. That role is the added host. On a research preview tunnel, the correction steps are valid from release 3.0.0.